Jonas works at a marketing agency and is taking the Claude Academy course "Building with the Claude API" to automate headline drafts. In the key form he stops at a setting that asks which account the key is tied to and isn't sure whether to change it.

That setting is the Linked account field in the Create key dialog of the Claude Console, reached from the API keys page. For this course, he leaves it on his own account. The other course choices are 'Anthropic Course' for Name, a period such as 30 days for Expires, and Default workspace for Scope. If Jonas doesn't find Linked account in his dialog, that can be expected, because the fields shown depend on his organization and role.